Claude Opus models span all four tiers of the minimum cacheable prompt length, the size a prompt must reach before prompt caching stores it:

- 512 tokens: Claude Opus 5.6, Claude Opus 5.5, Claude Opus 5
- 1,024 tokens: Claude Opus 4.8, Claude Opus 4.1
- 2,048 tokens: Claude Opus 4.7
- 4,096 tokens: Claude Opus 4.6, Claude Opus 4.5

These values apply wherever the model is available on the Claude API, Claude Platform on AWS, Claude Models on Google Cloud (Google managed) and Claude in Microsoft Foundry.